**Reviewer's Checklist: The Numbers in an ic-memo Draft**

This checklist covers the quantitative parts of an investment committee memo drafted with the `ic-memo` skill from Anthropic's `anthropics/financial-services` repository.

**Presentation**
- Financials and returns appear in tables, since the skill tells Claude not to rely on prose alone.
- The file is a professionally formatted Word document (.docx) by default, or Markdown when a quick review is wanted.
- If the user supplied the firm's standard memo template, the draft uses it.

**Section IV, Financial Analysis (2-3 pages, the longest section)**
- Historical performance shows revenue, EBITDA (earnings before interest, taxes, depreciation and amortization), margins and cash flow.
- Quality of earnings adjustments, working capital analysis and capex (capital expenditure) requirements are all present.

**Section VI, Deal Terms & Structure (1 page)**
- Enterprise value is given with its implied multiples.
- Sources & uses (S&U), the table of where the deal's money comes from and where it goes, is included.
- Capital structure/leverage and key legal terms are covered.

**Section VII, Returns Analysis (1 page)**
- IRR (internal rate of return) and MOIC (multiple on invested capital) are shown for base, upside and downside scenarios.
- The key assumptions driving returns are stated, along with a sensitivity analysis.

**Consistency**
The skill says financial tables should tie, meaning their figures agree, and gives Claude three checks: EBITDA bridges, S&U balances, and the returns math is consistent.